**`Anthropic`, `readline` and `dotenv` in the TypeScript MCP client**

Besides the MCP SDK, `index.ts` in the TypeScript Model Context Protocol (MCP) client tutorial pulls in three modules. `Anthropic` is the default import of `"@anthropic-ai/sdk"`. `readline` comes from `"readline/promises"`. `dotenv` reads environment variables out of the `.env` file when `dotenv.config({ quiet: true })` runs.

```typescript
import Anthropic from "@anthropic-ai/sdk";
import readline from "readline/promises";
import dotenv from "dotenv";

dotenv.config({ quiet: true }); // load environment variables from .env
```